A platform administrator at a manufacturing firm, Dmitri, is filling in a configuration file for a monitoring job. The job looks up individual lines of work from Claude agents running on Amazon Bedrock, and the file asks for a hostname. He has only the path and does not know which server to put in front of it.

Requests to Get Session Thread (Amazon Bedrock), an endpoint of the Claude API's beta Managed Agents interface that retrieves one execution thread of a session, go to the regional Bedrock host. The AWS region is part of the hostname, and the path starts with `/anthropic/v1`:

```
https://bedrock.$AWS_REGION.amazonaws.com/anthropic/v1/sessions/$SESSION_ID/threads/$THREAD_ID
```

Dmitri sets `AWS_REGION` as a variable in the configuration file and builds the host as `bedrock.$AWS_REGION.amazonaws.com`. The job then supplies `SESSION_ID` and `THREAD_ID` for every lookup that it makes.